Creating breakout rooms in the Zoom Windows Meeting SDK means navigating two steps down from `IMeetingService` to the Level 3 helper `IBOCreator`. Four sibling helpers share that level with it, namely `IBOAdmin`, `IBOAssistant`, `IBOAttendee` and `IBOData`. In the singleton hierarchy guide of the partner-built Zoom plugin, found in Anthropic's knowledge-work-plugins repository, all five hang from the controller that handles breakout rooms, which is named `IMeetingBOController`.